An unattended Claude Code session has no one to answer a permission prompt, so a tool call that needs approval would be left waiting. Denying such calls rather than prompting for them keeps the session working, and the key that does this is `permissions.denyInsteadOfPrompting`. Only two places accept it: the user's `~/.claude/settings.json` and organization-deployed managed settings. It does not belong in a project or local settings file.